A finance lead at a logistics startup asks why last week's Claude usage on Vertex AI cost more and why the route-planning assistant now feels slower. The engineer, Tobias, had switched on a setting that lets Claude reason before it answers, and he had applied it to every request, including simple address lookups.

That setting is extended thinking, and both symptoms are its known trade-offs. All tokens that Claude generates during the thinking phase are charged, and the additional processing time increases response latency. In return, the feature significantly improves Claude's ability to handle complex tasks with greater accuracy. Tobias should weigh each kind of request separately and keep extended thinking only where the improved intelligence justifies the extra cost and wait time. A tangled multi-stop scheduling problem may pass that test, while a quick lookup may not.